**Are Compliance API local sessions for Excel and Word still beta?**

*We pull local session data from the Claude Compliance API, and my notes mark the Office add-in sessions as beta. How do I even recognize them?*

Your notes need an update. As of September 24, 2026, the Compliance API local session endpoints, which cover sessions on users' machines, are out of beta for Claude for Microsoft 365 sessions in Excel, PowerPoint, Word, and Outlook. You can recognize these sessions by `product_surface`: their values begin with `office_agents`. Match on that prefix instead of a single exact string. The September 24 change is specific to sessions in those four apps.